**Preparing MCP data so that the Claude API can accept it**

Before handing Model Context Protocol (MCP) data to Claude from a client you manage, resolve any resource links with that MCP client. A link left unresolved is one of three things that can stop a conversion; the other two are content types and MIME types that the Claude API doesn't support. The code that enforces this is the set of client-side MCP helpers in the Anthropic SDK, whose conversion functions report an error (`UnsupportedMCPValueError` in most languages) when they meet such a value.